**Q: I place `cache_control` on message blocks by hand and shift it forward each turn. Can I do that on a message thread?**

A breakpoint can't be moved or removed once you've sent it on a thread. Message threads (Messages API beta, header `message-threads-2026-08-12`) keep the conversation on the server and are append-only, so earlier messages stay as you sent them.

Take care when you replay, which means resending the full conversation from your own copy in a new request with `"thread": {"type": "create"}`. Strip the breakpoints from earlier messages and keep one on the last block. A request with `thread` can carry at most 4 breakpoints. To cache each turn without hand placement, send a top-level `cache_control` on every request of the thread.